Every AWS resource for a new customer-owned storage bucket belongs in a single region: the one you entered while connecting the bucket in the Claude Console. That rule holds for Enterprise Frontier Safeguards (beta) on Amazon S3 even if the header of the setup file mentions some other region. A new bucket should also be built from no other file than the current one, which creates seven IAM roles and comes from the **Connect storage** dialog.